An application built on a Mythos or Fable model can obtain JSON that matches its own schema from Claude Platform. The four Mythos IDs that allow this are `claude-mythos-preview`, `claude-mythos-5`, `claude-mythos-5-1` and `claude-mythos-5-2`, and the three Fable IDs are `claude-fable-5`, `claude-fable-5-1` and `claude-fable-5-2`. The application sends a JSON schema with its request and the response follows it, using the stable feature named structured outputs.